When an application that calls Claude Models on Google Cloud (Anthropic managed) runs into its rate limits, the issue concerns Claude and not the Google Cloud account. The same is true when a request returns an API error or when a developer needs help with one of the Claude models. Anthropic runs this API, and all three kinds of issue go to Anthropic Support. The link for getting help is https://support.claude.com/en/articles/9015913-how-to-get-support.